**`allowedWorkspaceFolders` and the SSH user's home**

`allowedWorkspaceFolders` shouldn't include the SSH user's home for Claude Desktop SSH remote sessions, nor a folder that contains the home, such as `/home`. Claude can read files in a listed folder, and the home holds SSH keys and shell startup files. Marking the entry read-only is no remedy: setting `mode` to `ro` on `~` doesn't keep Claude from changing those files.